**Q: Our sales manager likes the idea of the command-center page from rfq-to-quote. I told her it doesn't write anything into our systems. Did I get that right?**

You did. Alongside its quote documents, the rfq-to-quote skill of the Claude for Manufacturing plugin produces a Sales command-center page. The page shows commercial performance for the period, and it carries the intake record and the quote by reference. It is an artifact that you place, and nothing is written to a system. The skill points to `../../shared/command-center.md` for the details of the Sales page and why it is never a write.